The final review in the 3-statement-model skill, from Anthropic's financial-services repository on GitHub, lists five tasks for Claude before a financial model counts as complete. If the model has scenarios, Claude toggles through all of them to confirm the checks pass in each. Every #REF!, #DIV/0!, #VALUE! and #NAME? error is reviewed and then resolved or documented. A search for placeholder values confirms that all input cells are populated. Units are verified as consistent across tabs, and a clean version is saved before any further modifications.